`build-mcp-app` is the skill that `build-mcp-server`, the entry point of the mcp-server-dev plugin, hands off to when it recommends an MCP app, a Model Context Protocol server with interactive widgets rendered in chat. The entry skill tells Claude to make that recommendation when elicitation is too limited. Elicitation has the server send a flat JSON schema that the host renders as a native form, and its flat-form constraints do not fit every tool. The listed triggers for moving up to an MCP app are custom layout, large searchable lists, visual content and live updates.